A 400 with no error code, returned by the Admin API on a request about an admin, calls for checking the credential and the address it is sent from. An `ant` CLI sign-in token must belong to an admin and, with IP allowlisting on, come from a listed address. Federation rule tokens cannot manage admins. API keys need the API key exception, plus an admin linked account for personal or service account keys. If the conditions are met, the organization might not support managing admins through the API, so try the Claude Console.